Participants still present in a Zoom Video SDK session have no leave time yet, so the Zoom plugin's client-side JavaScript tracker substitutes the current time with `participant.leaveTime || now`. Each person's end time minus join time is divided by 1000 and then by 60 to give minutes, and those minutes are summed. Three values come back: the session's duration, the participant-minute total rounded to two decimals, and the number of participants. The method doing this is `calculateUsage()` on `UsageTracker`, in the "Minutes Calculation for Billing" guide.

```javascript
return {
  sessionDuration: (now - this.sessionStart) / 1000 / 60,
  totalParticipantMinutes: Math.round(totalMinutes * 100) / 100,
  participantCount: this.participants.size
};
```